The owner of a small coffee roastery buys beans from abroad and pays some suppliers in foreign currency. Her costs depend on two moving numbers, the world price of coffee and the exchange rate, and she wants to check both while planning her budget with Claude.

The Alpha Vantage MCP Server, listed in the Claude marketplace, supplies both. It provides forex and currency exchange rates, and it provides global commodity prices covering gold, silver, oil, natural gas and agricultural goods. Among its tools is one named `COFFEE`, which fits her business. Other commodity tools in the listing are `ALL_COMMODITIES`, `ALUMINUM`, `BRENT`, `COPPER` and `CORN`. To use them, she adds the server with the "Add to Claude" link on its page on claude.com.